A repository administrator found that a pull request passed its approval check although no person had reviewed it. She had written this rule in the Claude Approvals policy file, `.claude/approvals.yml`, meaning "anyone on the team":

```yaml
# under rules
  - purpose: "Scripts take one approval."
    paths: ["scripts/**"]
    verdict: { claude: approves, seats: [{ count: 1, from: everyone }] }
```

The `from` key names the accounts that count toward the set, and `everyone` includes bots, among them Claude's apps. When a set's `from` list includes Claude, for example through `bots`, `everyone`, or `bot:claude`, and every applicable verdict says `approves`, Approvals can count Claude toward that set. The **Claude Approvals** check can then pass without human review.

To keep Claude out of the count, she names people instead. Because the author can fill a seat, she excludes authors too: `from: [acme/release, "!pr/authors"]`.